**Turning a single MCP tool call into a load test**

An MCP Inspector command with `--method tools/call` and `--tool-name <name>` normally calls the tool one time. To have it call the tool over and over as a load test, keep those two options, or supply a scenario instead of the tool name, and add one switch. Options like `--load-rate` and `--load-requests` cannot be used without that switch, since every `--load-*` flag depends on it. The switch is `--load`.

```bash
mcp-inspector --cli <server> --method tools/call --tool-name search \
  --tool-arg query=mcp --load --load-requests 500 --load-rate 50
```